Getting current information from the web with `claude-mythos-preview` means running it on one of three platforms: Microsoft Foundry, Claude Models on Google Cloud (Google managed) or the Claude API. Besides Claude Mythos Preview, three other Mythos models (`claude-mythos-5`, `claude-mythos-5-1`, `claude-mythos-5-2`) and three Fable models (`claude-fable-5`, `claude-fable-5-1`, `claude-fable-5-2`) can search the live web. Each of the seven does so through the web search tool on Claude Platform.